To connect their Claude organization to an app, a customer chooses the organization, reads that it will pay for the usage at its own rates, decides on a spend cap, and reviews the app's abilities along with that cap. The matching screens are **Select an organization**, **How it works** (click **Continue**), **Set a monthly spend limit**, and a final review with **Link and authorize**. All four name the app and offer **Cancel**. Together they form the approval page of Linked billing, a Claude API beta.